**A teammate wants to add an agent on `claude-opus-5-6`, and our gateway config only lists Sonnet. Will it work, or do I have to change something?**

You have to add an entry. With `inference.provider: gateway`, a self-hosted Claude Managed Agents server refuses any model missing from `inference.gateway.model_map`. That map pairs each model ID an agent can name with the ID the gateway expects, so every model your agents use needs its own line:

```yaml
inference:
  gateway:
    model_map:
      claude-opus-5-6: "corp-claude-opus"
      claude-sonnet-5: "corp-claude-sonnet"
```

Put quotes around every value. One format has an extra rule: if `format` is `vertex-raw-predict`, a `model_map` value can't contain a colon.